An operations analyst at a small lender spends his mornings on two chores: tracing why payments failed and checking the receipts and documents customers upload. He is curious what parts of such work another bank has handed to AI. Anthropic's customer story about bunq lists both. With Claude, bunq investigates complex banking issues autonomously, which means Claude plans and then executes the steps of an investigation into failed payments, transaction disputes and account issues. bunq also uses Claude to process documents instantly through image recognition, handling receipts and verifying documents automatically. So the two tasks on the analyst's list, investigations and document checks, are both things bunq describes doing with Claude.